**My Bash hook never fires on a new Windows laptop**

*Fresh Windows setup, no Git Bash installed. Claude Code runs shell commands happily, but my PreToolUse hook on `Bash` hasn't triggered once. What did I break?*

You didn't break anything. On Windows without Git Bash, Claude Code turns on the PowerShell tool automatically and does not register the Bash tool at all. With no Bash tool, there are no `Bash` calls to match, so a hook limited to that name never fires on the machine. The commands you see running go through the PowerShell tool.

Change what the hook matches to `Bash|PowerShell`, which covers both tools. The `tool_input` fields are the same for each, with the command string in `command`.